**We'd like our integration to leave notes on Zoom tasks and tidy them up later. What does the API give us for comments?**

The Zoom Tasks API lets you read, add and delete comments on a task. The Zoom plugin's Tasks reference, in Anthropic's knowledge-work-plugins repository, groups three operations under the Comment tag, shown here with their operation IDs:

```
GET    /tasks/items/{taskId}/comments               GetAV1TasksComment
POST   /tasks/items/{taskId}/comments               addComment
DELETE /tasks/items/{taskId}/comments/{commentId}   DeleteTaskComment
```

To leave a note, send a POST (`addComment`). A GET (`GetAV1TasksComment`) retrieves the task's comments. For cleanup, `DeleteTaskComment` needs both the `{taskId}` and the `{commentId}` of the comment being deleted.